Rashid, a freelance developer, is wiring up an agent that makes requests to several outside services, but the key he is storing belongs to only one of them. He wants to say which destinations receive it.

That choice sits in `auth.environment_variable.networking` on the `anthropic_beta_vault_credential` resource, part of the Anthropic Terraform provider. The `networking` attribute sets the outbound hosts on which the secret value is substituted, and it has two optional nested options: `limited` and `unrestricted`. Since Rashid has a specific destination in mind, he uses `limited`, which takes an `allowed_hosts` list:

```terraform
networking = {
  limited = {
    allowed_hosts = ["api.example.com"]
  }
}
```

The block belongs inside `environment_variable`, next to `secret_name` and `secret_value_wo`. A separate attribute, `injection_location`, governs which part of the request, body or header value, may receive the secret.